Deciding whom to phone today is easier with leads already scored and talking points written. Claude can select the day's best leads and prepare a call card for each, working by default with Apollo, Clay, Gmail, Google Calendar and HubSpot. In the Small Business plugin (Pro, Max, Ultra, Team and Enterprise plans), the command for this is /call-list. The scoring underneath it, based on engagement, fit and urgency, comes from the skill it runs, lead-triage.